**Q: A teammate is leaving, and our nightly job runs on her personal key from the Claude Console. Will it keep working?**

No. Personal keys, which the Claude Console added on August 27, 2026, act as the person who created them, with that person's permissions, and stop working when that person leaves the organization.

The same release added service account keys. One of these acts as a service account, with that account's permissions, and stops working when the service account is archived. That makes it a better fit for a job that should outlast any one employee. Both key types help organization admins track usage per account and ensure key usage is legitimate. Workspace API keys remained supported in that release as a legacy option.